An organization that wants to disable Anthropic's Compliance API goes back to the control it used when it first enabled the API. That control is the toggle labeled **Compliance API**, which handles both directions. Switching it off affects each kind of data differently: for example, new Activity Feed events stop being recorded, while earlier ones stay in place. Claude Console organizations with Enterprise Frontier Safeguards can't disable the API this way on their own.